**Readiness checklist for a Rust program that drives Claude Managed Agents**

Run through these items before a prototype built on the Rust SDK's beta Managed Agents methods (those under `client.beta()`) goes into regular use.

**Tool calls and approvals.** A custom tool is one that your own program executes, and an approval is your answer to a call whose evaluated permission is `Ask`. Prototypes usually do both inside the `match` that follows `stream.try_next()`:

```rust
Event::AgentToolUse(call) if call.evaluated_permission == Some(Permission::Ask) => {
    confirm(&call.id, approve(&call.name, &call.input)).await?;
}
```

Here `approve` is your decision function and `confirm` sends the decision to the session. Written this way, the loop answers one call at a time and reads nothing while `approve` waits.

- [ ] Slow tools and approvals have been moved into `tokio::spawn`, so the loop goes on reading.
- [ ] Any of them that are blocking code, such as a terminal prompt that waits for a person, use `spawn_blocking` in place of `tokio::spawn`.

**Interrupted streams.** The session's server-sent events stream is not guaranteed to last until the turn finishes.

- [ ] A stream that ends mid-turn triggers recovery.
- [ ] An error from `try_next()` triggers the same recovery.
- [ ] Recovery reopens the stream and catches up from the session's event history.

**Webhook secret.** This item applies if the program also receives Managed Agents webhooks.

- [ ] `ANTHROPIC_WEBHOOK_SIGNING_KEY` is set in the deployment's environment.
- [ ] The client is built with `Client::from_env()`, which reads that variable. The call `client.beta().webhooks().verify(&body, &headers)?` accepts the raw body and the headers, with no parameter for a secret.

**Platform.** If you use a cloud platform's client, confirm that it is `platforms::aws` or `platforms::google_cloud`, the only two that have these methods.